Tom, a brewery's production planner, has just asked for a chart of weekly output. He wants to know where the file will end up and whether he can change the colors himself later without starting over.

The last step of the create-viz skill, in Anthropic's Data Analyst plugin, answers both questions. It tells Claude to do four things: save the chart as a PNG file with a descriptive name, display the chart to the user, provide the code used so the user can modify it, and suggest variations. Charts are saved to the current directory, so that is where Tom looks for the image.

Since the Python code comes with the chart, he can edit it directly. The suggested variations can include a different chart type, a different grouping or a zoomed time range, such as a closer view of his busiest month.